**I'm new to this. Once I've got the scvi-tools skill from the Bio-Research plugin, what's the intended way of working through it?**

The skill, part of Anthropic's knowledge-work-plugins repository, lays out five steps. First, find the workflow that fits your task in its model table and workflow table. Second, open the reference file that matches that workflow, since it holds the detailed steps and code. Third, draw on the scripts in the `scripts/` folder so that common code doesn't have to be rewritten. The last two steps cover problems: `references/environment_setup.md` is the file to consult for installation or GPU issues, and `references/troubleshooting.md` is the one for debugging. For example, someone with RNA+protein data would find totalVI in the model table and then read `references/citeseq_totalvi.md`.